**Tool output in my local session transcripts from the Claude Compliance API stops at about 10 KB. I assume setting the limit to 0 turns truncation off?**

No, `0` is not a valid value. Use `-1`, which requests the server maximum of approximately 1 MiB. Two query parameters on the local session messages endpoint apply, and both default to 10000 bytes. `tool_use_input_max_bytes` caps each tool-use input, and `tool_result_max_bytes` caps each text item inside a tool result.

```
GET /v1/compliance/apps/sessions/local/{local_session_id}/messages?tool_use_input_max_bytes=-1&tool_result_max_bytes=-1
```

Truncation can't be removed entirely: values larger than the server maximum are clamped to it. Cuts fall on a code-point boundary, so no character is split in the middle.